A manager asks a hospital system's employment counsel to approve a dismissal. The employee came back from protected leave three weeks ago. Counsel wants circumstances like this caught every time.

The employment-legal plugin in Anthropic's claude-for-legal repository collects such warning signs at setup. Its cold-start interview asks, "What makes a termination scary?" and raises these high-risk flags:

- a recent complaint (harassment, discrimination, whistleblower)
- a recent return from protected leave
- protected class combined with thin documentation
- anything else that has caused the user trouble before

The last item lets her add patterns from her own experience. The flags feed /termination-review, the plugin's skill for reviewing terminations, and every future termination memo gets checked against them before that skill concludes. The result is a draft for attorney review.